**Matching a remediation session to its finding and project**

Not every Compliance API record of a Claude Code remediation session says which Claude Code Security finding or scan project it concerns. Those two tagged IDs are left out of some events, for instance ones logged before the fields existed. Where they are present, a `claude_code_security_vulnerability_fix_session_created` activity from `GET /v1/compliance/activities` holds the finding in `finding_id` and the finding's project in `scan_project_id`, so parsers should handle either being missing or null.